Turning repeated cache writes into cache reads is the goal once input cost outweighs everything else in an agent workload. Take a codebase that must be checked for bugs, style and test gaps. One worker can do the three checks in sequence, reusing the prefix it stored on the first pass, or a smaller number of parallel workers can share a prefix that matches byte for byte. Either design relies on Claude API prompt caching, which reuses only an exactly matching prefix.